A bicycle rental company runs its repair desk from Slack. Mechanics paste ticket text and manual excerpts into the channel by hand, because Claude has no way to reach the systems where that material lives.

A Claude Tag Bundle fits this gap. A Bundle is a named set of access, such as connectors, repositories, plugins, credentials, and domains, and it can carry optional instructions for Claude. Once the Bundle is attached to a Slack channel or workspace, Claude can work with the team's tools there.

The company could have a Bundle named Repair tools that holds the manuals repository, plus an instruction such as "Check the manuals before you suggest a part." A developer then attaches it to the repair channel with the Claude Tag API, which is in beta and open to Claude Enterprise organizations only.